In the same week, a restaurant group's payroll administrator handles one cook who quit, another who was let go, and a server who says she missed several breaks. He assumes both cooks' last checks share one deadline.

Anthropic's wage-hour-qa skill (employment-legal plugin, anthropics/claude-for-legal) warns against that assumption: final-pay timing differs in many states between termination and resignation. For "When is final pay due?", Claude is told to research the applicable state rule, including whether timing differs for the two kinds of departure and whether waiting-time or late-pay penalties apply.

The server's complaint gets parallel treatment. For "Do we have to provide meal/rest breaks?", Claude researches the applicable state rule and any penalty-pay consequence for missed breaks. In both cases the skill sends Claude to current, cited research rather than to a remembered rule.